Fallback after a refusal can be set up in two places when building on the Claude API: on the client, by registering middleware, or on the server side, by way of the `fallbacks` parameter. Code for each option ships with Anthropic's SDKs for Python, TypeScript, Java, Go, Ruby, C# and PHP, though not Rust. Both are shown in the refusal-fallback examples in the `examples/` directory of those repositories.